`container` is not present on every Claude API response, even after code execution has produced one earlier in the conversation. The field identifies the code execution container through `container.id`. When a later response arrives without it, a manual tool-use loop should hold on to the ID it already has and keep sending that ID as the `container` parameter on subsequent requests.